**Steps to adopt a configured Slack channel without clearing it**

A Slack channel where Claude is already configured can come under Terraform with its stored Claude Tag settings intact. Claude Enterprise organizations on the beta Claude Tag API follow these steps:

1. Find the channel's `slch_` ID, which differs from the ID that Slack assigns.
2. Write the block below in place of a resource block.
3. Generate `channel.tf` with `terraform plan -generate-config-out=channel.tf`.
4. Read through the generated settings.
5. Finish with `terraform apply`.

```hcl
import {
  to = anthropic_beta_claude_tag_slack_channel.incidents
  id = "slch_011CZkZmRt4vNq8sHbYw2KdX"
}
```

After the apply, you may remove this `import` block.